**Calling the Plugins API without a beta header**

A request to the Claude Plugins API (Claude Enterprise organizations only) can go out with no beta header, provided that it includes `anthropic-version`. A client uploading a Plugin to `POST /v1/organizations/plugins` thus has a choice: send the version header, or send the optional beta header. Omitting both is not allowed. The optional header, accepted but never mandatory, is `anthropic-beta` with the value `ce-plugins-2026-09-01`.